**Trying a different prompt for a single run**

A newsletter-editing product has one agent that copyedits every issue. For the anniversary edition, the editor wants different instructions, and the developer is about to clone the whole agent, use the clone once and abandon it.

Managed Agents on Claude Platform handles this at the session level. An agent's `model`, `system` and `tools` are normally set on the agent object. A session can override them for that session only by using the `agent_with_overrides` form of its `agent` parameter, which in the Python SDK is passed to `client.beta.sessions.create` (beta namespace).

The override is scoped to the one session, so the anniversary run gets its own system prompt while ordinary issues keep using the agent's settings. An agent must still exist first. The regular sessions continue to reference it as `agent=agent.id` or `agent={"type": "agent", "id": agent.id, "version": agent.version}`.